Priya maintains a Node MCP server that loads its settings from a file named on the command line. When she starts it in the MCP Inspector with `--config /etc/myserver.conf`, her server never receives the path. The Inspector has its own `--config` flag, which opens a read-only session file, and it consumes the argument.

A bare `--` separator fixes this. In the Inspector's web client (the default) and its TUI client, everything after `--` is handed to the target command as that command's own arguments:

```bash
mcp-inspector node build/index.js -- --config /etc/myserver.conf --verbose
```

Now both `--config` and `--verbose` reach `build/index.js`. This ordering holds for the web and TUI clients only. The CLI client (`--cli`) splits the other way, treating what comes before `--` as the target and what follows as Inspector options.